**Why is the send call nested inside the `with ... stream` block?**

*Python samples for self-hosted Claude Managed Agents indent `events.send` under the stream context. Looks backward to me. Can I move it above?*

Leave it nested. A session's event stream delivers only the events that come after it opens, so a message sent earlier can produce events that your loop never sees. Open the stream, then send:

```python
import os

from anthropic import Anthropic

client = Anthropic()
session_id = os.environ["SESSION_ID"]

with client.beta.sessions.events.stream(session_id) as stream:
    client.beta.sessions.events.send(
        session_id,
        events=[
            {
                "type": "user.message",
                "content": [{"type": "text", "text": "Which files did you change?"}],
            },
        ],
    )
    for event in stream:
        ...  # handle events here
```

`client.beta.sessions.events.send` is how you give an existing session another message. If your loop stops when a turn ends, wait until the session is idle before you run it.